While wiring a recipe app to a Model Context Protocol (MCP) server, a junior developer gets stuck. The server holds the recipe text, and he can't tell what message his code should send to get one, or what will come back.

He needs to read an MCP resource, which is information that a server exposes for direct inclusion in prompts. The exchange has two messages. His client code sends a ReadResourceRequest to the MCP server, and the server answers with a ReadResourceResult that holds the actual content of the resource. In a Python MCP client, this call makes the request, and `result` holds the server's answer:

```python
result = await self.session().read_resource(AnyUrl(uri))
```

Here `uri` is the string that identifies the resource, and `AnyUrl` is imported from pydantic.